**When not to create a new CA for an MCP tunnel**

A Claude Enterprise MCP tunnel has two places for certificate authorities (CAs), and adding a new CA fills one. So if you issue the proxy's certificate yourself ("Your own server certificate") and a CA that you made for this purpose is active on the tunnel, take its `ca.crt` and omit the create and add steps. Under "Your own CA", reuse has a second condition: setup must not have refused the active CA. You then need both `ca.crt` and `ca.key`, and you remove your working copy of the key once setup has run.